Dmitri, a learning-and-development analyst, is arguing with a colleague who says that skill at working with AI is too fuzzy for anyone to measure. Dmitri wants an example of someone measuring it through what people visibly do.

Anthropic's AI Fluency Index is that example. It measures 11 observable behaviors across thousands of Claude.ai conversations, with the aim of understanding how people develop AI collaboration skills. The index is presented in "Anthropic Education Report: The AI Fluency Index", which Dmitri can open from Claude Academy's "Collaborating with AI" collection. When he cites it, he should say that the conversations measured came from Claude.ai.